**`/export`, `/plan` and `/skills` in the Claude Code VS Code extension**

`/export`, `/plan` and `/skills` became typed commands in the VS Code extension with Claude Code 2.1.280 (September 22, 2026).

- `/export` runs Export conversation, which copies or saves the conversation as plain text.
- `/plan` switches to plan mode, sends a first planning prompt, or shows the session's plan.
- `/skills` opens the Slash commands dialog.

The release also extended that dialog to list each skill's source, token estimate and on/off state, with a click to change the state.